Autocomplete shows two similarly named client classes to a developer adding Claude to a crop planning service that runs on Amazon Bedrock, and he can't tell which one to construct. Both come from `Anthropic.Bedrock`, the Anthropic C# SDK's NuGet package for Bedrock, and the endpoint being called settles the matter.

If the service talks to `bedrock-runtime`, using the `InvokeModel` API, the class is `AnthropicBedrockClient`. Give it `AnthropicBedrockCredentialsHelper.FromEnv()` or pass explicit credentials.

If the service talks to `bedrock-mantle`, the class is `AnthropicBedrockMantleClient`. It can take a `MantleAwsClientOptions` config object, which is optional.

His first step is to confirm which endpoint the crop planning service uses, then pick the class that goes with it.